**Ordering rule for `notifications/subscriptions/acknowledged`**

`notifications/subscriptions/acknowledged` confirms a `subscriptions/listen` subscription in the Model Context Protocol (MCP) 2026-07-28 specification, and its position is fixed. It MUST be the first message the server sends that carries the subscription's ID in `io.modelcontextprotocol/subscriptionId`. The server also MUST NOT send any notification on the subscription before acknowledging it. On stdio, this order applies per subscription ID, so messages from other subscriptions MAY come earlier on the shared channel.